A marketing agency's campaign-report agent uses a sister company's key from inside its sandbox. The agency has already marked the sister company's organization as trusted, and most calls go through. The developer now wants the same key to kick off an automated Claude Code job.

In Claude Managed Agents (beta), the Claude API rejects certain calls from cloud sandboxes with `limited` networking when the key belongs to another organization, meaning one other than the organization running the session. Access tokens and API keys from trusted organizations don't count as another organization's, which explains why those calls succeed.

There is one exception. When a call triggers a Claude Code routine, a trusted organization's credential is still treated as another organization's. Trust won't change how that call is classified, so the developer should make the routine-triggering call from outside the sandbox.